To keep Claude's permitted networks always correct, an event-ticketing developer wrote a loop that re-sends the same desired list twice a second. Nothing changes between runs, yet the loop soon hits 429 responses.

The Admin API's IP allowlist endpoints (beta, header `admin-ip-allowlist-2026-10-22`) allow each organization 60 writes and 300 reads per minute. A write counts even when it changes nothing, so 120 identical writes a minute is double the limit. These limits are separate from those of other Admin API endpoints.

On a 429, the loop should wait for the time given in the `retry-after` header. It should also read first and write only on a difference, as in this Python SDK sketch:

```python
client = anthropic.Anthropic()
desired = ["198.51.100.0/24", "203.0.113.0/24"]

current = client.beta.organization.ip_allowlist.retrieve()
if set(current.ip_ranges) != set(desired):
    client.beta.organization.ip_allowlist.update(
        ip_ranges=desired,
        ip_ranges_version=current.ip_ranges_version,
    )
```